**An allocator's questionnaire asks how our firm governs its use of AI. I assume Claude treats that like any other due-diligence question. Correct?**

Yes, according to Anthropic's guide "The AI investment firm." In its investor relations use case on drafting questionnaires from a governed answer bank, the guide says Claude handles questions about the firm's own AI governance the same way as the rest. That means Claude drafts the answer into the allocator's template using approved language and prior responses, and it cites a source for the answer. If the firm has no approved answer to an AI governance question, Claude routes that question to subject-matter experts.